Sofia builds a homework helper on Claude and has added "think it through first" to every prompt, so even a simple vocabulary lookup now feels slow. That technique is chain-of-thought (CoT) prompting, in which Claude explains its reasoning step by step, and it doesn't suit every request. The evaluation answers in the Claude Cookbook guide "Retrieval augmented generation" (July 2, 2024) give two key factors for deciding.

One is whether the task requires in-depth thinking that a human would need to work through. The other is the latency that CoT brings. A multi-step word problem meets the first test, while defining a single word does not, so Sofia can drop the instruction there. Weighing latency alone is incomplete: in the recorded run, Claude 3.5 Sonnet failed a Claude 3 Haiku answer that ignored task complexity.